An editor at a trade newsletter remembers that Claude's answer in Cowork came with sources attached. The developer who pulled the conversation into the newsroom's archive has the full paragraph but no source references, and the block is flagged as truncated even though it ends on a complete sentence.

The flag has an explanation in the Compliance API, which returns transcripts of local sessions (those on users' machines) to Claude Enterprise organizations. The endpoint `/v1/compliance/apps/sessions/local/{session_id}/messages` omits citation metadata on `text` blocks, for instance the source citations on an answer that draws on web search results. It returns the text itself and sets `truncated` to `true` on the block.

A `true` value can thus mean that citations were removed, so the archive shouldn't automatically label such an answer as cut short. Footnotes can't be rebuilt from citation metadata, since the transcript doesn't carry it.